"How many tokens did we burn through, and what did they cost?" A developer who builds a language-tutoring service on Claude needs those two numbers for a budget chart. She started with Anthropic's two product analytics APIs, the Claude Code Analytics API and the Claude Enterprise Analytics API, but her chart has nothing to do with coding productivity or feature adoption.

The better fit is the Usage and Cost Analytics API, which tracks token usage and costs for an organization. It is the one to choose when the need is token and spend data rather than product analytics, and it serves both Claude Console and Claude Enterprise organizations. On Claude Enterprise, an Analytics API key works with it: an Enterprise Admin API key created in claude.ai with the `read:analytics` scope. The guide is at https://platform.claude.com/docs/en/manage-claude/usage-cost-analytics-api.